**Will my "stay on task" system messages invalidate earlier thinking?**

*I'm new to preserved thinking and nervous about adding anything mid-run. Model is Claude Sonnet 5.5.*

No. The preserved-thinking check asks whether the conversation before a replayed thinking block is unchanged. A mid-conversation system message added at the end is append-only, and so is a `text` block placed after the last `tool_result` in the new `user` message. Neither form affects the check.

Frequency is the real risk on your model. Claude Sonnet 5.5 can ignore your own instructions and reminders if one follows every tool result, so don't send one after each result. When you do send a reminder, put it in its own system message after the `user` message that carries the results, apart from the user's words.